A restaurant group's analyst sees one blended Claude cost for all its chains, but wants each chain separately and sometimes only two of them. Every chain has its own organization linked under the group's parent organization.

The Usage and Cost Analytics API (beta) offers two parameters that only a parent organization's key can use, a `read:analytics` key created at the parent level. `group_by[]=organization_id` gives each child organization its own rows. In the Python SDK:

```python
import anthropic

client = anthropic.Anthropic()

rows = client.beta.organization.analytics.cost.list(
    starting_at="2026-10-01T00:00:00Z",
    ending_at="2026-11-01T00:00:00Z",
    group_by=["organization_id"],
    limit=100,
)

for row in rows:
    print(f"{row.group.organization_id}: {row.cost.amount} cents")
```

`amount` is in cents. For the two-chain view, `organization_ids[]` limits the report to the listed children. An ID that isn't one of the parent's children matches nothing, and children with HIPAA readiness enabled are omitted without notice.